Where do the stronger model's tokens go when they are missing from a response's totals? On a Messages API request using the beta advisor tool, the top-level token counts describe the executor model alone. The consultation runs as its own sub-inference and is charged at the advisor model's price, so mixing it into those totals would blend two rates. To price the response, walk through `usage.iterations[]`. Apply executor rates to every entry typed `"message"`, and apply advisor rates to every entry typed `"advisor_message"`.